A rendered Helm chart should show the digests of your own images once a Claude Enterprise MCP tunnel is pinned to builds that include a forward proxy's certificate authority (CA), so check for them in the rendered output. To get there, edit `values.yaml` and reuse the `gateway` and `tunnel` keys that exist instead of adding second copies. For every image that you rebuilt, give its `repository` and `digest`: the `tunnel-gateway` values go under `gateway.image`, and the `tunnel-client` values go under `tunnel.client.image`.

```yaml
gateway:
  image:
    repository: registry.example.corp/tunnel-gateway
    digest: <digest>
```